**The agent can't save over the manuscript**

A small publisher runs a copy-editing agent on Managed Agents. Its instructions say "edit the chapter in place," but the agent's sandbox refuses the write, and the editor never receives a revised version.

A session's sandbox on Claude Platform has one path for inputs and another for results:

- `/mnt/session/uploads` is where Files API uploads appear when they are mounted as session resources. These files are read-only.
- `/mnt/session/outputs/` is where the agent writes files that the application can download with the Files API.

The fix is in the instructions. The agent should read the chapter from `/mnt/session/uploads` and write the edited copy to `/mnt/session/outputs/`. The publisher's backend then downloads that copy. It can't retrieve the original manuscript the same way, since files a developer uploads are not downloadable.